**One-page brief for a manager approving Claude Mythos 5.2**

*What is being adopted.* Claude Mythos 5.2 is Claude Fable 5.2 offered under a separate name to verified organizations. The model is the same, and so are its specifications and prices, so any sizing or cost estimate made for Fable 5.2 carries over unchanged.

*The gate.* Only organizations verified through one of Anthropic's verification programs can use Mythos 5.2. The Cyber Verification Program is one example. Access is requested by applying to whichever program covers the organization's use case, so the first task is to identify that program.

*Where it runs.* Once verified, a team has five platforms to choose from:

1. Claude API
2. Amazon Bedrock (bedrock-runtime)
3. Claude Models on Google Cloud (Google managed)
4. Microsoft Foundry
5. Claude Models on Google Cloud (Anthropic managed)

The two Google Cloud entries are separate offerings, and a plan should name the one it means.

*How long it lasts.* Anthropic released Claude Mythos 5.2 on November 9, 2026, and lists its lifecycle status as "Active (verification required)". The retirement commitment is "not sooner than November 9, 2027". That date is the earliest possible retirement, one year after release, and it should not be recorded as a scheduled shutdown.

*What to read on safety.* A system card reports a model's safety evaluations and deployment decisions. Mythos 5.2 has no card of its own: a single card covers Claude Fable 5.2 and Claude Mythos 5.2 together, and that joint document is the one to circulate.